**My allow rule `mcp__a` has always covered my MCP server `a__b` too, since it's a prefix. After updating Claude Code it doesn't. Is this a bug?**

No, the change was deliberate. Claude Code 2.1.299 (October 14, 2026) changed MCP allow rules, the permission rules that allow an MCP server's tools, to reach only the server they name. As a result, `mcp__a` no longer allows a server named `a__b` or `a_`. Write the rule as `mcp__<server>__*` with the server's whole normalized name. For a server whose normalized name is `a__b`, that is:

```
mcp__a__b__*
```

Check your agents as well. The same release changed agent `tools:` lists to take only the named MCP server's tools, and a server whose name contains `__` is listed there as `mcp__<whole name>__*`.